**Q: How do I put an age limit on transcripts from the Code tab in Claude Desktop?**

Use the `desktopSessionCleanupPeriodDays` setting. It sets an age limit for transcripts, meaning saved conversation records, that come from Claude Desktop's Code tab. You configure it in user settings or in managed settings.

The name is easy to confuse with `cleanupPeriodDays`, which is a different setting. That one goes in `settings.json` and changes Claude Code's default 30-day transcript retention. When the transcripts you want to age out are the ones from Claude Desktop's Code tab, `desktopSessionCleanupPeriodDays` is the setting made for them.